**Q: What should I look for when reviewing a case timeline that Claude built from discovery?**

Two checks apply specifically to chronologies. Verify the temporal relationships between events, meaning which event came before, after or alongside another, and confirm that no key events are missing. In a vendor dispute, for instance, check that a scope change request and a missed milestone appear in the order in which they happened, and look for any important event that the timeline omits. The general checks on Claude's discovery analysis also apply before anything reaches a brief or a client: cited document numbers should match the discovery index, dates should align with the case timeline, and quotes should be accurate.